**Q: Which setting turns thinking off on Claude Sonnet 5.6? I want plain answers.**

No setting does that. Claude Sonnet 5.6 accepts only adaptive thinking, where the model determines when and how much to think, and a request that disables thinking gets a 400 `invalid_request_error`.

How this affects you depends on the model you're leaving. From Claude Sonnet 5.5, Claude Sonnet 5 or Claude Haiku 5.5, the change is losing the ability to disable thinking. From Claude Sonnet 4.6, 4.5, 4 or Claude Haiku 4.5, the biggest change is that thinking is always on, even when a request never mentions it.

Either omit `thinking` or set its type to `"adaptive"`. To minimize thinking, lower the effort in your Python Messages API call:

```python
output_config={"effort": "low"}
```